A few developers on Kwame's team report that Claude Code quits as soon as they launch it, even though they signed in successfully earlier. The affected machines all still have an API key from an older project. The day before, Kwame had copied the login settings into the server-side policy "to be thorough."

That copy is the likely cause. `forceLoginMethod` and `forceLoginOrgUUID` should be left out of the settings that Claude apps gateway policies deliver, the ones defined in the `managed` section of `gateway.yaml`. If either key is included, Claude Code can exit at startup on machines that have an API key, an auth token, or an `apiKeyHelper`, even after developers sign in.

Kwame removes both keys from the gateway policies. `"forceLoginMethod": "gateway"` stays in a managed source on each machine, such as `managed-settings.json`.